**`server.trustedCA.configMapName` is unset in our cluster. What are the steps to make self-hosted Claude Managed Agents accept an SMTP certificate from our own authority?**

Create a ConfigMap from your certificate authority's certificate, saved as `ca.pem`:

```bash
kubectl -n cma-server create configmap cma-trusted-ca --from-file=ca.pem
```

Then set `server.trustedCA.configMapName` to `cma-trusted-ca` and restart the server. Expect the restart to fail any check that is running. If your values file has `earlierNames: true`, the earlier object and command names apply.

These steps are for Kubernetes deployments where that setting has no value yet. Where it's already set, add the certificate to the existing ConfigMap's `ca.pem` instead, since other connections can use it.